**Troubleshooting: Claude Design output doesn't look like our brand**

**Symptom.** People in your Team or Enterprise organization are generating designs with Claude Design. The results work, but the fonts, colors, and components feel generic and don't resemble your company's look.

**Likely cause.** The team started creating before anyone set up a design system, the shared definition of your brand, typography, color palette, and component patterns. Off-brand but functional output is the expected result in that situation, which is why design system setup is meant to come before broad access.

**Fix.** Assign experienced designers to the job. Anthropic recommends including both brand designers and product designers, so that brand identity and product UI patterns are both covered. They should:

1. Create the organization in Claude Design.
2. Finish the onboarding flow.
3. Upload brand assets such as codebases, slide decks, or other design references.
4. Confirm that the designs Claude generates match the brand.

**What not to do.** There is no need to ask every employee to upload logos or style references. After a designer has set up the design system, each project created in the organization picks it up automatically.

**If one system isn't enough.** A company with several brands or sub-teams can keep more than one design system in the same organization.

**Who can change it.** Creating and editing design systems is open to any member who has Claude Design access. On the Enterprise plan, admins can restrict who can publish design systems, set the organization default, and delete design systems.